In a fantasy role-playing game, Claude Sonnet 5 plays the innkeeper and replies in one unchanging JSON format for dialogue. The game server hands it different functions depending on the player's progress: trading at first, then quest-granting, then fast travel. Replies lag whenever the function list shifts, though nobody touched the response format.

The cause is the grammar cache. On Claude Mythos Preview and models numbered 5.5 or lower, the Claude API compiles a structured outputs schema into a grammar and caches it for 24 hours from last use. When a request combines structured outputs with tool use, changing its set of tools invalidates that cache, just as changing the schema's structure does. Sending a stable set of tools with each innkeeper request avoids that invalidation. Edits confined to `description` fields don't invalidate it.